**Which pod do I run `doctor` in?**

*Helm install of a Claude Enterprise MCP tunnel; the tunnel client never connects. Several pods. Does it matter which?*

Pick one that isn't Ready, and look at its status before anything else. If the status is `Running`, put its name in place of `<pod>` and run the tunnel client's diagnostic:

```bash
kubectl -n mcp-tunnel exec <pod> -c tunnel-client -- \
  /tunnel-client doctor --config /etc/tunnel-client/config/tunnel-client-config.yaml
```

Fix whichever check fails. If the status is anything other than `Running`, skip `doctor` and treat the problem as a rollout that doesn't finish, where the pod's status points to the fix. The command assumes the install name `mcp-tunnel`, so substitute yours if it differs.